An administrator who plans to connect Claude to Outlook, SharePoint, OneDrive or Teams with service principal authentication needs a different plan, since that method isn't supported. Claude gets to these services through permissions that a user delegates. The rule comes from the Microsoft 365 connector, which supports user-level access only.